**What do we need in place before our team can start capturing ideas as intent.md files?**

Anthropic's AI-native SDLC playbook sets no prerequisites for capturing intent. It does call for three pieces of infrastructure:

1. Access to Claude for people who are not engineers, through claude.ai or Cowork.
2. An agreed template for intent.md, the Markdown proto-spec that records what is wanted, why, and under which constraints.
3. A shared home for intent that is under version control and that the product owner watches.

With those available, an originator can brainstorm with Claude, have the idea written in the template, and commit it where the product owner will pick it up.